**When trying another mode won't clear the error**

Switching from `mention_only` to `automatic` and retrying is pointless if the Slack channel itself has no place for a mode. Any non-`null` value gets `400` from the Claude Tag API (a beta for Claude Enterprise organizations) in that situation. Channels stored under the ID of an Enterprise Grid can be among those affected. Claude's participation there follows what people select in Slack, so the change has to be made in Slack. These are the channels that can't store a `reply_mode`.